**"Active" and "legacy" at the same time?**

*Claude Opus 5.5 carries both words in its status. That reads like a contradiction. Does it shut off on September 22, 2027?*

The status "Active (legacy)" means Claude Opus 5.5 is still available to call, although a newer model, Claude Opus 5.6, is now the current Opus.

As for the date, read it as a floor. Claude Opus 5.5 was released on September 22, 2026, and its retirement will come no sooner than September 22, 2027, a year after release. That wording rules out an earlier retirement, but it doesn't fix that day as the shutdown. You can keep sending requests to `claude-opus-5-5` for now, and you should consider migrating to Claude Opus 5.6.